**`read_only` on a Bundle credential**

`read_only` is a boolean field on the Claude Tag Bundle credential object, which represents a secret that a Bundle holds for an outside service. A credential whose `read_only` is true is changed in claude.ai rather than through Update Bundle Credential, the beta Claude API endpoint for editing credentials. The endpoint's example response shows the value `false`:

```json
"read_only": false
```